Contacting your Anthropic account team comes before any rebuild when a Google Cloud Storage bucket for Enterprise Frontier Safeguards (beta) needs a key other than its original one. The same applies if the default key was changed and you can't set it back. Reach the team first. Registering a new bucket with a new name, and applying a new setup file from a new empty folder, wait until after that contact.